**Q: Turning on source references for a document in the Claude API. What do I change?**

Add two fields to the document block in your message: `title` and `citations`. In Python they look like this:

```python
"title": "earth.pdf",
"citations": { "enabled": True }
```

The `title` field gives the document a readable name. Setting `citations` to `{"enabled": True}` tells Claude to track where it finds information, which activates the citations feature: references from Claude's answer back to specific parts of your document. Both fields sit at the top level of the document block, next to `type` and `source`, and not inside the `source` object.